**Auditing subagent skills ahead of the 0.20.0 upgrade**

To keep sessions starting after a move to self-hosted Claude Managed Agents 0.20.0, list the skills of each agent next to those of its subagents. Look for distinct skills that carry an identical label, such as a parent's "summarize" and a subagent's separate "summarize". Session creation is refused in that case until one of the two is renamed or removed. The rule is that different skills in the group need a unique `name`.